`canUseTool` began to receive more Bash commands in version 0.3.347 of the Claude Agent SDK for TypeScript, a change marked as breaking. Read-only or `acceptEdits` Bash commands go to the callback when they contain `$`, brackets, comments, assignments, newlines or non-ASCII letters. Under `dontAsk`, or when the app has no callback, those commands are denied.